Traffic to Claude for Government is encrypted with HTTPS, which means a network appliance can add a header to it only by performing TLS inspection. The hosts that need this treatment are the Claude for Government domains the agency received at onboarding, plus a custom domain where the agency has one. Those same hosts define the scope of the rule that injects `Anthropic-Allowed-Tenant-Ids`, the header behind tenant restrictions.